**Q: Haiku 4.5 has vanished from my model list in the Claude app. I'm on Pro. Is this a bug?**

It isn't a bug. On October 29, 2026, Anthropic removed Claude Haiku 4.5 from the model selector, the menu where you pick which model answers you. The removal applied to the Free, Pro, and Max plans and covered three places: chat, Claude Cowork, and Claude Design. It included Claude Desktop and Claude Mobile, so opening one of those apps won't bring the option back on a Pro account.

Claude Haiku 5.5 replaced it. The change didn't affect Haiku 4.5 in Claude Code, on Team and Enterprise plans, or on Claude Platform (API), where it is still available.